Managed Agents works on Claude Models on Google Cloud (Anthropic managed) through the platform's own beta SDK client, such as `AnthropicGoogleCloud` in Python. Access is checked at the moment a session or a deployment is created. No further check happens while it runs. As a result, revoking an identity's access stops neither a session in progress nor a deployment, and each has to be stopped explicitly.